Most server-side failures in the Claude Tag API (beta, Claude Enterprise only) call for sending the identical request again, with exponentially growing waits and a cap on attempts. Before doing so, check what the request was for. Bundle creation is exempt from blind resending, and so are requests for a Claude Tag Bundle's repositories or plugins; for those lists, read the list again to see what was stored. This approach covers both the usually temporary `503` and the internal error `500`.